Output from an MCP tool that a program will process should be complete and predictable. That means structured data, every available field and piece of metadata included, and field names and types that stay consistent. These three requirements define the JSON format for tool responses in the Python MCP server guide of the mcp-builder skill, which Anthropic publishes in its anthropics/skills repository on GitHub.